Oluwaseun asked his coding agent for a Model Context Protocol (MCP) server for his clinic-scheduling side project and got questions back instead of code. Nothing is broken. The `build-mcp-server` skill from the `mcp-server-dev` plugin runs a short discovery phase before writing anything. It asks about:

- what the server connects to: a cloud API, a local process, the filesystem or hardware
- who will use it: only him, his team, or anyone who installs it
- the size of the action surface: a handful of operations or a large wrapped API
- user interaction: plain text results, structured input through elicitation, or rich UI widgets
- upstream auth: API keys, OAuth 2.0 or none

Next time, Oluwaseun can cover these five points in his opening message. The agent then skips ahead to its recommendation.